**Q: I run operations at a mid-sized company and a colleague mentioned Anthropic has a plugin for ops work. What is it, and do I have to be a Claude Code user to use it?**

You don't. The Operations plugin, published in Anthropic's GitHub repository anthropics/knowledge-work-plugins, is a business operations plugin designed primarily for Cowork, Anthropic's agentic desktop application. It also works in Claude Code.

The plugin helps with six areas: vendor management, process documentation, change management, capacity planning, compliance tracking and resource planning. Its README says it works with any ops team. You can run it standalone by supplying the details yourself, or connect tools such as your ITSM (IT service management) system and project tracker, which the README describes as making it "supercharged".